Most of Anthropic's Python SDK is generated from the OpenAPI spec, so a list of fields written by hand can fall behind when the generator adds something. CLAUDE.md in anthropics/anthropic-sdk-python calls hand-listing fields with no tripwire a mistake, and each new hand-written list needs a tripwire test, meaning one that fails on such an addition. For the streaming accumulator two exist already, to be kept passing in their stable and beta versions: the exhaustiveness test for `TRACKS_TOOL_INPUT` and `test_message_delta_fields_are_all_accumulated`.